For a forecast call, a sales team can get best, likely, and worst case scenarios from Claude, along with a single action attached to every deal that is at risk. Anthropic says the result follows the format that leadership expects. The command that generates it, named on the Claude for sales page, is:

```
/sales:forecast
```